Small charities use a grant-finding service that limits the spend on each search. A user types a follow-up question and sees an error, while the question that she sent seconds earlier simply hangs. The developer adds a retry loop, which changes nothing.

Both symptoms match the budget stop in Claude Managed Agents (beta) for a session with async tools, where the agent's tool calls run inside scripts. Once the session is at its budget, the next message gets a 400 error, and the server ends some of the open scripts itself. A message that the API accepted just before the cap is left waiting, at least until the budget is raised or removed.

The app should therefore offer to raise or remove the budget rather than resend. The budget amount is in cents, so "500" means $5.